**An emergency stop for bulk transcription jobs**

Old parish ledgers are transcribed in large bulk jobs at a genealogy website. After someone submitted a job with the wrong prompt, the on-call engineer asked for a panel that shows running jobs and halts one, without the power to start or erase any.

Claude Platform on AWS gives each stage of a message batch its own IAM action, so the panel's policy can be narrow:

| Stage | IAM action | Route |
| --- | --- | --- |
| Submit | `CreateBatchInference` | `POST /v1/messages/batches` |
| Enumerate | `ListBatchInferences` | `GET /v1/messages/batches` |
| Read | `GetBatchInference` | `GET /v1/messages/batches/{id}`, `GET /v1/messages/batches/{id}/results` |
| Stop | `CancelBatchInference` | `POST /v1/messages/batches/{id}/cancel` |
| Remove | `DeleteBatchInference` | `DELETE /v1/messages/batches/{id}` |

The panel gets `ListBatchInferences`, `GetBatchInference` and `CancelBatchInference`, each prefixed with `aws-external-anthropic:`. Submitting and deleting stay with the pipeline. Note the spelling: only the list action is plural.